The effort parameter steers adaptive thinking, and its default on the Claude API depends on the model.

| Default effort | Models |
| :---- | :---- |
| `high` | Claude Mythos 5.1, Claude Fable 5.2 |
| `medium` | Claude Opus 5.6, Claude Sonnet 5.6, Claude Haiku 5.5 |

When a model has no default effort listed, that model does not support the effort parameter.